# Worked Example: Setting a Marketplace Default with the Claude API

An administrator wants the Plugins in one of the organization's plugin marketplaces, the places that Plugins live in, to share an installation setting. The beta Plugin Marketplaces endpoints of the Claude API handle this in two calls.

**Step 1: see the marketplaces.**

```
GET /v1/organizations/plugin_marketplaces
```

List Plugin Marketplaces returns the most recent marketplaces first, and members' personal marketplaces appear along with the organization's own. The administrator picks one of the organization's own, because those are the marketplaces whose default the update call sets.

**Step 2: set the default.**

```
POST /v1/organizations/plugin_marketplaces/{marketplace_id}
```

Update Plugin Marketplace sets the marketplace's default installation setting. Suppose the marketplace holds Plugins A and B, and Plugin C is added after the update:

- Plugin A has no setting of its own, so the default becomes its organization-wide setting.
- Plugin B has its own setting, so it falls outside the group that gets the default.
- Plugin C arrives later with no setting of its own, and it gets the default as A did.

**Type names in the same reference.** A developer scripting this work will find `BetaPluginMarketplaceSource` defined alongside these endpoints. Its value is one of `"directory"`, `"github"`, `"gitlab"`, `"manual"` or `"public_git"`. The reference also defines three object types related to validation, which is a separate pair of operations from listing and updating: `BetaPluginMarketplaceValidationPluginWarning`, `BetaPluginMarketplaceValidationPluginWarnings` and `BetaPluginMarketplaceValidationPluginErrorObject`.